To test a hotel's booking site, a QA bot has Claude click through pages, run shell commands, edit test files, and execute small scripts. The team holds its own encryption key, and one engineer proposes dropping any tool whose stored data would escape it.

None of these has to go. Under customer-managed encryption keys (CMEK) on Claude Platform, the customer's key encrypts tool data stored at rest by:

- web search and web fetch
- code execution, bash, and text editor
- computer use and browser use
- structured outputs
- MCP connector (beta), advisor tool (beta), and context management (beta)

One entry has a condition: in CMEK organizations, structured outputs are turned off with Claude Fable or Claude Mythos models. A beta or research preview feature that Anthropic doesn't list as covered might fall outside CMEK.